**Decision guide: one Claude API call, your own agent loop, or managed agents**

Three approaches cover most of the ground when building on the Claude API. The choice depends on how many steps the work takes and on who should run the loop.

**Make a single call when one response is enough.** A call returns exactly one response. If the job requires Claude to take an action, examine the outcome, choose a next step and carry on, it is an agentic workflow, and a lone call cannot automate it.

**Write your own agent loop when you want to own the loop and the tools.** An agent loop sends messages with tools, runs any tool that Claude requests, feeds the result back, and stops when the stop reason is anything other than `tool_use`. The division of labor is fixed: Claude owns the reasoning, and you own the rest. Claude asks for a tool that you defined, and your code, such as a `run_tool(name, tool_input)` function that queries a database or calls an API, performs the work.

A hand-written loop does not need a redesign as the project grows. The loop behind a mock weather demo has the same shape as the loop behind a production compliance agent that reads a structural report, looks up building codes through a tool, and writes risk findings to a database. What changes is the tooling and plumbing: real tools, results streamed to the UI as server-sent events, and findings saved to a table.

**Use managed agents when you don't want to own the loop.** Managed agents run the same agent loop for you, on Anthropic's infrastructure.